When a learner in the AI School by MakeBox plugin asks for a lesson, the next step or an exercise, or wants to mark a lesson done, one component is meant to handle it. That component locates the lesson, opens it and works through it, then waits for the learner's confirmation before recording completion. In the plugin's Claude marketplace listing it is named lesson-navigator.